**Carrying the MCP version inside the request payload**

Each Model Context Protocol (MCP) request states its own protocol version in the payload under SEP-2575, "Make MCP Stateless" (created 2025-06-18). The version MUST go in the `_meta` field, whose type is `RequestMetaObject`. Unlike `progressToken`, which is optional there, the version entry is a required string, and its key is `"io.modelcontextprotocol/protocolVersion"`:

```json
"_meta": {
  "io.modelcontextprotocol/protocolVersion": "2025-06-18"
}
```

Since the SEP reached Final status it has not been updated, so the current specification is the place to confirm present requirements.